Three people share the work of connecting a crossword-hint generator to the Claude API. One owns SPIRE Server, one runs the service that publishes signing keys, and one has Claude Console access. They ask what they must agree on before splitting up.

For Workload Identity Federation, the answer is a single URL. SPIRE Server's `jwt_issuer` points at the public URL of the OIDC Discovery Provider, SPIRE's key-publishing helper, and becomes the `iss` claim in every issued JWT-SVID (SPIRE's signed identity token):

```text
jwt_issuer = "https://oidc-discovery.prod.example.com"
```

The provider's `domains` list, which determines the host serving the discovery document and signing keys, names the same hostname:

```text
domains = ["oidc-discovery.prod.example.com"]
```

The third person registers `https://oidc-discovery.prod.example.com` with Anthropic as the federation issuer, because Anthropic matches `iss` against that registration and fetches keys from its discovery document.